`No diff content` appears in Claude Code's `/diff` pane for a file whose git filter driver was switched off, since its hunks (the blocks of changed lines) would compare plain text with the form git stores. The same protection skips a git command that may read the working tree in four cases: the repository config can't be read in full, it contains an `includeIf` that is neither `gitdir:` nor `gitdir/i:`, it names a git-lfs extension, or it names a driver that can't be switched off. These rules hold where the filter-driver protection in the diff mod's bundled build is in effect.